### Checking context usage without sending token-count requests

A TypeScript Agent SDK application can read a session's context usage without Claude Code sending any token-count requests, as long as approximate per-category figures are acceptable. The answer is then built from local estimates plus the usage of the last response. On Agent SDK v0.3.257 or later, this mode is selected by passing `{ detail: 'summary' }` to `getContextUsage()`, in place of the default `'full'`.

```typescript
// q is the Query object that query() returned
const approx = await q.getContextUsage({ detail: 'summary' });
```